Two former classmates compare notes: one works in a company's legal department, one runs her own small practice, and each wants a tool that sends hard issues to the right person. A prompt to call the general counsel is useless to someone who has none. The corporate-legal plugin in Anthropic's anthropics/claude-for-legal repository handles this through the practice setting, a question in its cold-start interview, the setup skill run with `/corporate-legal:cold-start-interview`. The answer feeds every skill's escalation framing, meaning the wording used when a matter needs someone else's judgment. In-house users get "loop in GC," solo or small-firm users get "call outside counsel," and clinic users get "route to supervising attorney." The setting is recorded on a `**Practice setting:**` line in the `## Company profile` section of the plugin config.